**Logs and Usage: two views of request activity on Claude Platform on AWS**

**Logs**, a Claude Console page that requires the Admin role on Claude Platform on AWS, lists metadata for each request, such as time, model, workspace, token counts, and status. Its entries never include prompts or responses. **Usage** is the page for token usage by model, workspace, and dimension. Its data can lag, taking a few minutes to appear after a request is made.